To lighten the context that a Claude skill takes up, an author can shift detailed documentation into `references/` and replace the inline text with links to it. Anthropic's guide to building skills pairs those two moves with a length target of under 5,000 words for the skill's main file. Together the three steps form its first solution to large context issues, titled "Optimize SKILL.md size."